Mariana has just joined a small team that builds a language-tutoring app on the Claude API. A colleague tells her that several user records were set up on the Anthropic side last week, and she wants to see what exists in the organization, starting with the latest additions.

The Claude API has an endpoint for this, List User Profiles. A `GET` request to `/v1/user_profiles` lists the user profiles in your organization. By default the newest profiles come first, so Mariana needs no sorting parameters to see last week's records at the top:

```bash
curl https://api.anthropic.com/v1/user_profiles \
    -H 'anthropic-version: 2026-10-21' \
    -H "Authorization: Bearer $ANTHROPIC_API_KEY"
```

The profiles arrive in the response's `data` array. If the response also has a non-null `next_page` cursor, the listing is not yet complete.